**Does it matter how I sign in if I want charts in Claude Code?**

*I assumed anything built into Claude Code works for everyone, whatever account they use. Is the charts feature an exception?*

It does matter. The built-in charts mod, `cc-plugin-easel`, which gives Claude a tool for drawing charts, requires that you sign in with a claude.ai subscription. Being built in doesn't make it active everywhere: this mod is on only in sessions that meet its requirements. Sign-in is one of several. You also need Claude Code v2.1.321 or later (v2.1.326 or later for Team and Enterprise) on macOS or Linux outside WSL. To see whether your session has the mod, run `/plugin` and search the **Built-in** tab for its name, or the **Installed** tab before v2.1.333.